A build engineer named Sofia ships her Claude Code plugin as a packaged file, with no git history behind it and no version number in the manifest. She wonders what Claude Code will use to tell one release from the next.

Her marketplace entry uses the `archive` source type. When neither the plugin's manifest nor the marketplace entry sets `version`, Claude Code versions an `archive` plugin by a SHA-256 digest shortened to 12 characters. The digest comes from one of two places. If the marketplace entry has a `sha256` pin, the pin supplies it. If there is no pin, Claude Code uses the digest of the downloaded file.

With a pin, the version changes when Sofia changes the pin. A `version` field in the manifest, or else in the entry, takes precedence over the digest. These rules apply to marketplaces added by source.